**When `helm install` takes `--server-side=false` or `--force-conflicts`**

`helm install` can need an extra flag during a reinstall of the self-hosted Claude Managed Agents sandbox chart. `--server-side=false` applies when you use Helm 4 and your first install came from the release archive's Kustomize overlay:

```bash
helm install cma kubernetes/chart --namespace cma -f cma-values.yaml --wait --server-side=false
```

`--force-conflicts` applies on a retry. Add it when you repeat the reinstall step after a failure in which `.spec.replicas` is the only thing that conflicts.